**Questions and Answers: Dashboards, Digests and Deal Screening at Anthropic**

The answers below come from Alice Fong's article "How Anthropic's finance team uses Claude to shape the narrative behind the numbers," which Anthropic published on May 22, 2026.

*Who is Fong, and what time saving does the article report?*
She works on Anthropic's corporate finance and strategy team. The article says she uses Claude to free up 10 to 20 hours a week for higher-impact work while maintaining a single coherent financial narrative for the CFO and board.

*What do her colleagues use?*
Across the finance organization, they use many of the skills that are now packaged into Claude Cowork plugins for financial services.

*Do analysts need engineers to build dashboards?*
According to Fong, they don't. Finance and strategy analysts create interactive forecasting and cohort dashboards from a prompt, on their own, without SQL or engineering involvement.

*How does leadership get daily numbers?*
A revenue and metrics digest arrives in leadership's Slack each day at 7 am.

*How many acquisition targets does the corporate development and investor relations team screen with Claude Cowork?*
Fong puts it at three to four a day. The screening reports are built from notes and public data, then rolled up into memos in minutes.

*What does that team do with its time instead?*
It concentrates on judgment and making the call rather than on writing the first draft. Fong reports a similar shift in her own work, where reclaimed hours go to framing, scenario questions and forward-looking analyses.